Dmitri writes onboarding guides and often asks Claude Code to polish sentences that contain text such as `@README.md`. He means those characters literally, yet the mention gets replaced by the file's content.

That expansion is Claude Code's attachment processing. The environment variable `CLAUDE_CODE_DISABLE_ATTACHMENTS`, set to `1`, disables it, so a file mention written with `@` syntax goes out as plain text.

Placement matters. Claude Code ignores this variable in project and local settings, so adding it to the guide repository's settings would do nothing. Dmitri sets it in his PowerShell session before launching:

```powershell
$env:CLAUDE_CODE_DISABLE_ATTACHMENTS = "1"
claude
```

Set this way, it lasts only for that terminal session, which suits him, since he wants file content expanded on other days.